**Can the EFS verifier open an inventory report?**

Only its manifest files. In a customer-held Amazon S3 bucket for Enterprise Frontier Safeguards (EFS), the role for setup checks may list names under `inventory/*` and `safeguards-data/inventory/*` with `s3:ListBucket`, but reading is restricted to `manifest.json` and `manifest.checksum`. Objects under `slab/`, `media/`, `transcripts/` and the review prefixes are outside its policy. The Terraform copy published for review expresses this as `ListInventoryReports` and `ReadInventoryManifests` in `anthropic-verify`, two grants for calls that Anthropic did not make when the file was written.